With developer mode on in Claude Desktop, contractor Raj Mehta stared at the **Developer** menu and hesitated. Nothing mentioned government, and he had prepared a list of models and credentials that he expected to type in by hand.

The entry he needs for Claude for Government is **Configure Third-Party Inference**, even though the name suggests otherwise. In the window that opens, he clicks **Source** in the left sidebar. On a machine not yet configured, that item is at the bottom of the list and looks dimmed, but it responds to a click. He then enters the full address in **Bootstrap config URL**:

```text
https://<claude-for-government-host>/gateway-api/user/bootstrap
```

Raj can set his list aside. The other fields need no changes, since Claude for Government delivers the provider, credentials, and model list once the user has signed in.